**Does talking to Claude aloud use up plan limits?**

Speaking with Claude is not exempt from the usage limits of a subscription. Every spoken conversation draws on the regular limits set by the user's plan, whether that is Free, Pro, Max, Ultra, Team, or Enterprise. Anyone keeping an eye on their usage should therefore include the conversations they hold in voice mode, the Claude apps' feature for talking to Claude and hearing it reply.